**Q: My code reads `id` from the response after deleting a vault with the Claude API. That's the standard field, right?**

It is deprecated, so switch to `vault_id`. The beta Delete a Vault endpoint (`DELETE /v1/vaults/{vault_id}`) returns a `BetaManagedAgentsDeletedVault` object that contains both fields:

```json
{
  "id": "vlt_011CZkZDLs7fYzm1hXNPeRjv",
  "type": "vault_deleted",
  "vault_id": "vlt_011CZkZDLs7fYzm1hXNPeRjv"
}
```

The `id` field always has the same value as `vault_id`, namely the unique `vlt_...` ID of the deleted vault. Changing your code to read `vault_id` therefore gives you an identical value while moving off the deprecated field.